When a Model Context Protocol (MCP) client asks a server for ready-made instructions, what comes back is a list of messages. The list can hold user messages and assistant messages, and the client can pass it directly to Claude. The server feature that defines this set of messages is the MCP prompt, and returning the message list on request is how a server delivers a prompt to its clients.